## A collector can receive a broad cloud access token

An access token that opens everything a developer can reach in Google Cloud, or the Azure AI services they can reach, can go to an organization's OpenTelemetry collector. Claude Code 2.1.345 and later sends it when the developer uses in-app Workforce Identity sign-in (the Google Cloud token) or in-app Entra ID sign-in (the Microsoft token) and the Enterprise Admin Console has **Collector authentication** set to **Reuse the inference credential**. Neither token is restricted to Claude. Developers see the collector's host while signing in, in the row `Telemetry collector that also gets your token`.